An editor on a research publishing desk receives a quarterly results note and spots a table whose columns read FY24 and FY25 with nothing to show which figures are reported and which are forecast. The earnings-analysis skill in Anthropic's anthropics/financial-services repository covers this in the factual-accuracy part of its best-practices checklist. Year notation must be correct, with "A" marking an actual figure and "E" marking an estimate, so the columns need those letters. The same list has four more items for the editor to confirm: no typos in the ticker symbol, no typos in the company name, dates that are current and accurate, and correct quarter and year references. All five are meant to be verified before the earnings update is delivered.